A developer has been asked to automate a job she has never done, and she cannot tell whether the agent's output is any use. Outtake met this problem before writing any part of its Recon Agent, a cyber investigator built on Claude. Its engineers ran real cyber investigations themselves and pulled domain expertise from customers and design partners.

Their goal was to define what "good" looks like: what evidence matters, how to organize it, and what separates an actionable conclusion from a guess. That standard became the fixed reference point at every later stage.

Jack Hayford, engineering lead for Outtake's agent platform, called understanding what good looks like the most important thing about building long-running agents. His reason, quoted in Anthropic's July 2026 article: “Because ultimately you're ensuring that the agent can do that every single time.”